A voice-style kitchen timer assistant speaks in one-liners, so its PHP backend sets `maxTokens` low. Long cooking sessions are condensed into a summary along the way. Since moving to Claude Opus 5.6, the assistant occasionally forgets which dishes are in the oven.

The condensing is done by compaction, a beta feature in which the model writes a summary of the conversation. Claude Opus 5.6 writes longer compaction summaries than Claude Opus 5.5. When `max_tokens` is low (`maxTokens` in PHP and Java, `MaxTokens` in C# and Go), the summary can be cut off or missing entirely, and this can happen without any API error. A cap sized only for a one-line reply may be too tight. The developer should raise `maxTokens` enough to leave room for the summary.